`managed-agent-cookbooks/` in Anthropic's `anthropics/financial-services` repository (Claude for Financial Services) has one directory per agent for Claude Managed Agent deployment. It holds `agent.yaml`, leaf-worker subagents, steering-event examples and per-agent security notes. Each template references the same system prompt and skills as its plugin counterpart. A related file, `scripts/orchestrate.py`, is a reference event loop that routes `handoff_request` events between agents via the user's own orchestration layer.